pandas and openpyxl have separate roles in the xlsx skill of the excel-demo in anthropics/claude-agent-sdk-demos. The skill calls pandas best for data analysis, bulk operations and simple data export, and openpyxl best for complex formatting, formulas and Excel-specific features. For `pd.read_excel` it recommends three arguments: `dtype` to avoid type-inference issues, `usecols` to read specific columns of large files, and `parse_dates` to handle dates properly.

```python
pd.read_excel('file.xlsx', dtype={'id': str})
pd.read_excel('file.xlsx', usecols=['A', 'C', 'E'])
pd.read_excel('file.xlsx', parse_dates=['date_column'])
```